**Memory path: length and characters**

The `path` of a memory in a Claude API memory store (beta) has encoding limits in addition to its slash-separated structure. It must be in Unicode Normalization Form C, and it can be at most 1,024 bytes long. Control characters and format characters are not permitted. The line separator and paragraph separator, U+2028 and U+2029, are excluded as well. A new path sent to the Update a Memory endpoint to rename a memory has to satisfy all of these limits.